**Review: a rollout plan for Claude's Small Business plugin**

An office manager on a Team plan (Pro, Max, Ultra and Enterprise are also eligible) drafted four steps for using the Small Business plugin, whose skills are sets of instructions that Claude follows for specific tasks. A colleague commented on each.

**Draft 1: "Paste a description of our business into every request."**
Replace this with `smb-onboard`, the setup skill. It asks about the business, helps connect tools across all connectors, and saves the context, so every other skill already knows it.

**Draft 2: "Run `/plan-payroll` and let Claude submit payroll."**
The skill is right and the expectation is wrong. `/plan-payroll` runs `cash-flow-snapshot`, `invoice-chase` and `payroll-prep` to check that there will be cash for payroll, draft reminders for overdue invoices, and get the run ready. Submitting it is your step.

**Draft 3: "Build a custom skill to triage email."**
One exists already. `inbox-manager` sorts the inbox, tells you what needs you, and drafts replies in your voice. Its tools are Gmail, Google Calendar, Microsoft 365, Notion and Slack.

**Draft 4: "Keep doing the weekly chore in our booking tool by hand, because it has no official connector."**
Two skills that extend the plugin apply here. `build-connector` draws on the Claude connector directory and Zapier to connect Claude to a tool that lacks an official connector. The chore itself is a job for `build-agent`, which converts a task you keep repeating by hand into a skill that runs by name or on a schedule.